Protected health information (PHI) rules an organization out of Enterprise Frontier Safeguards (EFS) on Claude Platform: one that processes PHI doesn't get EFS. The opposite declaration has a cost too, because confirming in the Verification Portal that an organization doesn't process PHI rules out HIPAA readiness for that organization. A platform whose customers' traffic includes PHI therefore plans how to split that traffic first and accepts the EFS terms afterward.